Moving from reactive, manual controls to proactive, automated ones takes an organization from a score of 1-2 to a score of 5-6 when it assesses its AI readiness. Between those ends, an established program with regular audits is worth 3-4. This progression belongs to the risk and compliance dimension of the readiness matrix that appears in Anthropic's Enterprise AI Transformation Guide.